**New user here. Can I actually sketch out ideas or put together a spreadsheet-style thing inside Claude, or do I need to leave for another app?**

You can stay in Claude. Anthropic introduced three products together for this kind of work: Claude Whiteboards, Claude Sheets, and Claude Data. With them you can brainstorm on whiteboards, build sheets, and share data directly in Claude. For sketching out ideas, the one to look at is Claude Whiteboards, and for the spreadsheet-style work it is Claude Sheets. The announcement is titled "Introducing Claude Whiteboards, Claude Sheets, and Claude Data."